**Q: MCP tool call that asks for input first and then becomes a task. Message order?**

Model Context Protocol SEP-2322 (Multi Round-Trip Requests, Final, created 2026-02-03) gives four steps for switching from the stateless ephemeral workflow to the Tasks-based persistent one:

1. The client sends a tool call with task metadata.
2. The server replies with `inputRequests`, which terminates that original request.
3. The client sends a new tool call, completely independent of the first, carrying `inputResponses` along with the task metadata.
4. The server returns a task ID and processes the request in the background.

Every interaction after step 4 goes through the Tasks API. The task metadata is sent on both tool calls. This sequence is the design as accepted, and the current MCP specification governs any later changes.